Years of experiments left a mining software company with 208 plugins in one Claude configuration for Slack. A developer appends a new geology plugin, and the update fails with `400` `plugin_limit_exceeded`.

In the Claude Tag API (beta, Claude Enterprise organizations only), Update Bundle Plugins replaces the `plugin_ids` list of a Claude Tag Bundle, the set of contents attached to Slack channels or workspaces. A request that adds a plugin can carry at most 200 distinct IDs. A request that adds nothing escapes the limit, so the 208 IDs can go back unchanged or shortened. To get the new plugin in, he reads the current list, drops nine IDs, and sends the remaining 199 with the new one. He should choose those nine with care, because the update removes every plugin left out and a removed plugin can't always be added back.